**Q: Which commands does the ip-legal plugin show off at the end of setup?**

The cold-start interview in Anthropic's ip-legal plugin (claude-for-legal repository) presents six:

- `/ip-legal:clearance` runs a knock-out search for a proposed trademark against your portfolio and the register, with a confidence call.
- `/ip-legal:infringement-triage` runs a potential infringement through your enforcement posture for take-down vs. cease-and-desist vs. monitor.
- `/ip-legal:fto-triage` handles freedom-to-operate analysis for a proposed product.
- `/ip-legal:cease-desist` drafts a takedown or cease-and-desist letter, with escalation routing.
- `/ip-legal:oss-review` assesses open-source license obligations against your house positions.
- `/ip-legal:portfolio` shows what is due across trademark and patent renewals.